Voltn's connector for Claude exposes tools for organizing content and tracking activity on the Voltn file sharing platform. Among the names in its Claude marketplace listing are `create_folder`, `create_upload_link`, `copy`, `move` and `rename` for arranging content. For following activity and versions, the listing includes `file_activity`, `folder_activity` and `list_versions`.